The Modal connector for Claude, listed in the Claude marketplace, gives Claude a set of actions to carry out inside a user's Modal workspace. With it, Claude can run code on GPUs as well as CPUs, and it can deploy apps and update them. Claude can also start Modal Sandboxes, build images, and move files both into and out of Modal Volumes.